**We already ship a command-line tool. Can't agents just use that everywhere, including our mobile and web users?**

Not everywhere. Having an agent run a command-line interface (CLI) tool in a shell is fast, lightweight and builds on existing tooling, and Anthropic says it works great in local environments and sandboxed containers, anywhere with a filesystem and a shell. The common layer it gives between agents and services is thin, though. In its April 22, 2026 article on MCP, Anthropic notes that CLIs hit hard limits on mobile, web or cloud-hosted platforms that expose no container. Auth also depends on the CLI's own mechanism, usually a credential file on disk. Anthropic considers CLIs best suited to quick, permissive integrations in local environments.